The IT manager of a county parks department wants staff to ask Claude about their mail and calendars. His Microsoft 365 tenant is a GCC tenant, and he assumes that any government tenant needs one of the government cloud options.

That assumption is wrong for the local Microsoft 365 connector in Claude Desktop on 3P, which calls Microsoft Graph directly from each device. The optional `azureCloud` field of its `managedMcpServers` entry selects the Microsoft Entra and Microsoft Graph hosts. It takes `global` (the default), `us-gov-high`, or `us-gov-dod`, and the last two are for GCC High and DoD. A GCC tenant stays at `global`, so he can leave the field out.

An administrator on a GCC High tenant would set it:

```json
{
  "name": "Microsoft 365",
  "server": "microsoft365",
  "tenantId": "DIRECTORY_TENANT_ID",
  "clientId": "APPLICATION_CLIENT_ID",
  "azureCloud": "us-gov-high"
}
```